**Q: I assumed compaction in the Anthropic Python SDK just drops my oldest messages. Is that what `tool_runner` does?**

No, it summarizes rather than trims. As the Claude Cookbook described SDK-based compaction on November 24, 2025, `tool_runner` (the SDK's runner for agentic workflows with tools) acts once token usage exceeds the configured threshold. It pauses before the next API call and injects a user message requesting a summary of progress. Claude writes that summary inside `<summary></summary>` tags, which guide the model and are not parsed. The whole conversation history, every tool result included, is then replaced with only the summary, and the task resumes from that compressed context. Recent messages are cleared along with old ones, so only what the summary captures carries forward. For Opus 4.6, server-side compaction is recommended instead.